Ingrid, a landscape architect, finds her planting chart cramped in the chat column. Her colleague, who built the chart, wants to add an expand button without showing it where it can't work.

An MCP app widget asks the host to change its presentation with `app.requestDisplayMode({ mode })` from `@modelcontextprotocol/ext-apps`. The modes are `"inline"`, `"pip"` and `"fullscreen"`. The messaging reference in Anthropic's `build-mcp-app` skill says to check `getHostContext().availableDisplayModes` first and hide the control if the mode isn't offered.

```js
if (app.getHostContext()?.availableDisplayModes?.includes("fullscreen")) {
  expandBtn.hidden = false;
  expandBtn.onclick = () => app.requestDisplayMode({ mode: "fullscreen" });
}
```

The host responds by firing `onhostcontextchanged` with a new `displayMode` and new `containerDimensions`. The colleague's handler then re-renders the chart at the new size.